**Transcript search in Claude Code**

Transcript search, the Claude Code feature for locating text in a session's transcript, was improved in version 2.1.327, released November 17, 2026. From that release, a search found text in two more places: the edits made during the session and the files written during it. Running `claude --version` shows which version is installed.